Oksana, a platform engineer at a retailer, is replacing a set of shell scripts that manage the accounts her build jobs use in the company's Anthropic organization. She needs to know which operations a Go rewrite can call directly.

The Anthropic Go SDK manages organization service accounts through the beta service `client.Beta.Organization.ServiceAccounts`. Its five methods all work under `/v1/organizations/service_accounts`:

- `New` creates a service account.
- `Get` retrieves one by ID.
- `Update` changes one by ID.
- `List` returns a page of them.
- `Archive` archives one by ID.

`New`, `Get`, `Update` and `Archive` each return `*anthropic.BetaServiceAccount` with an `error`, so a single formatting function can handle all four results. `List` differs, returning `*pagination.PageCursor[anthropic.BetaServiceAccount]`. Every one of the five takes its own params struct, such as `anthropic.BetaOrganizationServiceAccountNewParams` for `New`.